Context awareness, which lets Claude Sonnet 4.5 and Claude Haiku 4.5 track their remaining context window, works automatically. No setting enables it, and developers never send its tags, because the Claude API injects them. One such tag, placed by the API in the system prompt of every request, states the total context window:

```xml
<budget:token_budget>200000</budget:token_budget>
```